# Troubleshooting: a hook in a Claude Code mod never runs

**Applies to:** mods in Claude Code v2.1.287 or later. A mod is a plugin whose hooks module registers hooks (event handlers) by calling `on` inside its `register` function.

**Symptom:** a hook has no effect, or the whole mod fails to load.

**First check: does Claude Code see the event?** Run `claude plugin validate ./first-mod`, using your own mod's directory, and find the `hooks:` line:

```text
  ❯ ./register.js hooks: session.start, tool.call, command.run{command=tally}, ui.render{component=Spinner}
```

Each entry is an event the module hooks, and braces hold its filter. If the event you meant to handle isn't listed, Claude Code won't call that hook. The `calls:` line gives the matching list of mods API methods the module calls.

**Cause: the event name isn't a literal.** The message `the event name passed to on() is not a string literal` means a variable or a loop supplied the name. Write one `on` call per event, with a literal such as `'tool.call'`.

**Cause: `on` was redeclared.** The message `"on" is declared again (shadowed)` means a second variable or parameter named `on` exists inside `register`. Rename it.

**Cause: the event name is misspelled.** Validation catches only some typos. `tool.calls` is rejected with `"tool.calls" is not an event`. `tol.call` passes validation, and the mod then doesn't load, so a passing run doesn't prove that the names are right.

**Confirming a name.** Search `claude-code/index.d.ts`, in the mod's `.claude-plugin/types/` directory, for each event name you use. Claude Code generates that file for the version you are running. It declares all events with their inputs and results, along with each mods API namespace and method and the elements each surface can draw.